**Q: My script resumes a Claude Code session with `-p` and sends a new prompt, but Claude never seems to receive it. The session had a deferred tool call, and that tool is no longer available. What's going on?**

You are seeing the default behavior. When you resume with `-p` and a deferred tool call refers to a tool that isn't available, Claude Code leaves the call pending, and the prompt you send doesn't get through to Claude. To have Claude Code drop that call instead, set the environment variable `CLAUDE_CODE_DROP_UNAVAILABLE_DEFERRED_TOOL` to `1` before your script runs the resume command:

```bash
export CLAUDE_CODE_DROP_UNAVAILABLE_DEFERRED_TOOL=1
```

The variable requires Claude Code v2.1.319 or later.